When several customers run into trouble with the same integration, a support manager can notice the trend and open the related tickets to find the root cause. Anthropic's case study attributes this to the analytics in Chatbase, a support platform that uses Claude, and names two further beneficiaries: product teams looking for improvement opportunities and executives making data-driven customer experience decisions.